Mateo is tuning a prompt for a code-review agent and wants a live count of how often it asks the stronger model for help, along with what it hears back. In Claude Managed Agents that stronger model is the advisor, and its consultations show up on the session's event stream under the name `anthropic.advisor`. With the Python SDK (`anthropic>=0.121.0`), a `client` and a running `session`:

```python
BETAS = ["managed-agents-2026-04-01"]
consultations = 0
with client.beta.sessions.events.stream(session.id, betas=BETAS) as stream:
    for ev in stream:
        if ev.type == "session.thread_created" and ev.agent_name == "anthropic.advisor":
            consultations += 1
            print(f"consultation #{consultations} ({ev.session_thread_id})")
        elif (
            ev.type == "agent.thread_message_received"
            and ev.from_agent_name == "anthropic.advisor"
        ):
            if any(b.type == "redacted" for b in ev.content):
                print("[redacted advice]")
            else:
                print("".join(b.text for b in ev.content if b.type == "text"))
        elif ev.type == "session.status_idle":
            break
```

The first branch detects a new consultation and prints its thread ID from `ev.session_thread_id`. The second reads the advice, which can arrive redacted. `BETAS` holds the Managed Agents beta header.